**Q: To get more out of `claude-opus-5-6`, I echoed its finished answer back in the next request and added nothing. I received a blank reply. Bug?**

That's a known cause of empty responses in the Claude Messages API. Such a response has exactly 2–3 tokens, no content, and `stop_reason: "end_turn"`. It typically appears when Claude determines that the assistant turn is already complete, and it shows up particularly after tool results.

In your case, Claude had already determined that it was done, and a request that returns its completed response with nothing added leaves that determination in place. For the same reason, resending an empty response without modification won't help. The other common cause is text placed immediately after tool results.